**Reading 400, 403 and 404 from a `limited` cloud sandbox**

Claude Managed Agents (beta, header `managed-agents-2026-04-01`) restricts the Claude API calls that code can make from inside a `limited` cloud sandbox. A restricted call returns 400, 403 or 404. Two things decide which one: what the call does, and whether the key belongs to the session's organization or to another organization. The API also rejects calls beyond the ones named here, so a call's absence from this page doesn't guarantee that it succeeds.

*404 has the narrowest meaning.* Among these restrictions, it appears on file upload and download requests made with another organization's key.

*403 is the usual answer to another organization's key.* Such a key gets 403 on the remaining Files API requests and on Messages API, Message Batches API, Models API and similar requests. It also gets 403 when it reads agents, sessions, environments or deployments, reads or archives vaults or vault credentials, or reads memory stores, memories or memory versions. These errors, and the 404, reach sandboxes in stages from December 14, 2026.

*403 doesn't always point to the key's owner.* Creating or updating an `mcp_oauth` vault credential with a `refresh` block (`Refresh` in the C# and Go SDKs) returns 403 whichever organization owns the key, and it fails that way already, before December 14, 2026.

*400 can be a restriction too.* Validating an `mcp_oauth` vault credential already returns 400 with a key from the session's organization. With another organization's key, the same call can return either 400 or 403, so error handling can't rely on one code.